A wholesale flower distributor wants two things from its Claude organization's event history: a digest emailed every Sunday, and a notifier that tells the IT lead about new events as soon as possible. One developer hopes a single fetch routine suits both.

The Compliance API Activity Feed offers two consumption patterns, and each job matches a different one.

The digest fits window polling, which requests activities between `created_at.gte` and `created_at.lt`. It suits a pipeline that runs on a fixed schedule, prefers stateless workers, and can tolerate replayed or overlapping windows.

The notifier fits cursor-driven incremental reads, where a cursor from one response is saved and sent on the next request. That pattern gives the lowest latency between an activity occurring and its ingestion, and avoids re-reading pages already drained. It requires a durable place to keep the cursor between runs.